A touring theatre company's access report shows the baseline availability of each collection of Claude add-ons. Two rows puzzle the developer: a company collection nobody configured says `not_available`, and a stage manager's own collection shows nothing.

Both rows match how the Plugins API, available to Claude Enterprise organizations, fills `default_installation_preference` on a marketplace (a collection of plugins). On an organization marketplace, the field is the organization-wide value for every plugin inside that has no setting of its own. If nobody has ever set it, it reads `not_available`. A member's personal marketplace has `null` there.

To change the company collection's default, the developer sends `default_installation_preference` to `POST /v1/organizations/plugin_marketplaces/{marketplace_id}` with an Enterprise Admin API key holding `write:plugins`. Once set, the default cannot go back to `null`. The same request on a personal marketplace returns `403`.